It's Friday afternoon, and Dev's pull request is waiting on a slow test suite. He'd like it merged without sitting there to click the button.

In the Code tab of the Claude Desktop app, he opens the **⋯** menu beside the pull request's title in the **Changes** card and turns on **Merge when ready**. This switches on GitHub's auto-merge for that pull request. In local, SSH, and WSL sessions, Desktop asks for a squash merge, except when the repository disallows squash merging or the base branch uses a merge queue.

In SSH and WSL sessions, the option can be turned on for github.com pull requests that list his account as author; any other pull request needs auto-merge turned on at GitHub. If the repository doesn't allow auto-merge, **Merge when ready** doesn't turn on, so auto-merge must first be enabled in the GitHub repository settings.